An `OK` from the signature check is your condition for moving on once setup has rerun on a Claude Enterprise MCP tunnel whose setup-created certificate authority (CA) is being replaced. The check confirms that the server certificate now in storage was signed by the CA now in storage, and it applies to Helm and Docker Compose alike. If `OK` doesn't appear, stop there and leave everything unrevoked. The check opens the step called **Serve the new certificate**.